Marcus, a roofing contractor, has just seen his first custom report and found it useful. He would take it weekly, while his partner dislikes software that nags about recurring features.

The report-pack skill in Anthropic's Small Business plugin covers both reactions. It tells Claude to offer a schedule one time only, after a run the owner found useful. Offering earlier is ruled out because a cadence offered on a pack nobody has seen yet is "a subscription pitch."

The question is asked plainly, as in "Want this every Monday morning?" If Marcus says yes, the cadence is saved with the report definition in the `report-builder` skill and confirmed in one line: "Saved. This runs every Monday morning." If the answer is no, or there is silence, the offer is dropped and never made again.